Nobody on the team behind a community theatre's ticketing helper remembered the ID of their main workspace, so the token request was written with a shortcut:

```json
{ "workspace_id": "default" }
```

The line sits in the body of the Workload Identity Federation exchange, `POST /v1/oauth/token`, which swaps an identity provider's JWT for a short-lived Claude API token. It works: the literal `default` selects the organization's Default Workspace. That form is deprecated, however, and the field should hold the Default Workspace's own tagged ID:

```json
{ "workspace_id": "wrkspc_..." }
```

The same applies to the team's other service, which relies on the Anthropic SDK and environment variables. `ANTHROPIC_WORKSPACE_ID` also accepts `default`, that usage is deprecated too, and the `wrkspc_...` ID is the replacement in both places.